**Deleting groups that came from our identity provider**

*Some of our Claude Enterprise access groups were pushed in by our identity provider. I assumed I could delete them through the API like the rest. Can I?*

Not while a directory is connected. In the Claude API, an RBAC (role-based access control) Group that an identity provider provisioned has the source type `"scim"`. The Delete RBAC Group endpoint, `DELETE /v1/organizations/rbac_groups/{rbac_group_id}`, can't remove a group of that type for as long as the directory connection is in place. If you're writing a cleanup script and your directory is connected, leave the `"scim"` groups out of the list of IDs you send. The RBAC Groups API itself is offered only to Claude Enterprise organizations.